**`puts` and `print` in a Ruby STDIO MCP server**

`puts` and `print` send their text to standard output (stdout) by default. For that reason they must never appear in a STDIO-based Model Context Protocol (MCP) server written in Ruby, meaning one that communicates over standard input and output. Anything written to stdout corrupts the JSON-RPC messages and breaks the server. This line is an example of what to keep out:

```ruby
# Bad in a STDIO server
puts "Processing request"
```